Every student on Hannah's tutoring platform has a database record that includes the ID of their latest conversation with the agent. To show a "continue where you left off" card, her code lists all conversations in the project and loops until it finds the matching ID.

A direct lookup fits better. The Claude Agent SDK for Python (`claude-agent-sdk` v0.1.51 or later) provides `get_session_info()`, which returns the metadata for a single session when you already know its ID. For one row it is cheaper than listing everything with `list_sessions()`, which scans the project's transcript directory and returns metadata for each session.

```python
from claude_agent_sdk import get_session_info

PROJECT_DIR = "/path/to/project"  # the cwd passed to query()

def resume_card(stored_session_id: str) -> str:
    info = get_session_info(stored_session_id, directory=PROJECT_DIR)
    return info.summary
```

`list_sessions()` remains the call for views that need many sessions, such as a sidebar.